**My `permissions` block has `contents: read`. Enough for federating with the Claude API?**

Not by itself. Workload Identity Federation starts from an identity token that GitHub signs for the workflow run, and GitHub Actions issues that token only to jobs that explicitly request it. The permission that makes the request possible is `id-token: write`. Keep `contents: read` and add the missing line:

```yaml
permissions:
  id-token: write
  contents: read
```

This block can sit at the workflow level or at the job level, and either placement is valid. Once it's declared, a step in the job can fetch the token, which the workflow then exchanges for a short-lived Anthropic access token to call the Claude API.